**Auto-update is on for our marketplace and I pushed changes, but developers still have the old plugin in Claude Code. What did I miss?**

Check whether your plugin's `plugin.json` sets `version`. If it does, that value has to go up with every release. Claude Code compares `version` to decide whether an installed plugin has an update, so an unchanged value gives it no sign that your push is a new release. Raise it, push to the repository again, and make the bump part of your release routine. This matters for a plugin your Team or Enterprise organization installs on developers' machines through Claude Code managed settings, where updates come from the marketplace (the repository that lists the plugin) while auto-update is on.